**Questions and Answers: Adding Languages to a Shopify Store with Reversia**

Reversia is an e-commerce translation platform for Shopify, built on Claude. These answers reflect Anthropic's case study on the company, written when Claude Sonnet 4.6 was its primary translation model.

**How many languages are available?**
Reversia supports 110+ languages, regional variants among them, and it adds no per-language surcharge. More than 100 brands use the platform.

**How long does a new language take to launch?**
It takes minutes, down from two to three weeks. Once the merchant activates the language, the whole store is translated automatically, including products, collections, metafields, URLs, SEO metadata and internal linking. Manual verification of links or of content completeness is not required.

**What happens when the store changes later?**
Each store is monitored in real time. New or updated content triggers a fresh Claude translation within 1 to 3 minutes, without manual intervention. Behind this is a pipeline on Google's Cloud Run, where Cloud Tasks manages job priority.

**Will brand names be translated?**
A merchant can exclude brand and product names through Reversia's glossary, the set of merchant-defined translation rules. Excluded names remain the same in every language.

**Can a merchant control wording or local conventions?**
The glossary can force a specific translation, such as always rendering "vestiaire" as "wardrobe" in English. It also accepts free-form instructions in natural language, for example "Adapt shoe size conventions for the German market."